Dana, an operations lead, keeps a spreadsheet that maps long opaque identifiers to notes such as "production key". Her team registers several encryption keys with the Claude API, and nobody can tell the records apart without the sheet.

A readable label can be stored on the record itself. The Create External Key endpoint, `POST /v1/organizations/external_keys`, which creates an external key config for the organization, takes an optional `display_name`: a human-friendly name of 1 to 255 characters. An empty string falls below the minimum length. The returned `ExternalKey` object includes a `display_name` field, which is null if none was set, so any dashboard Dana builds should handle null.

```json
{
  "provider_config": {
    "type": "aws",
    "kms_arn": "arn:aws:kms:us-east-1:111122223333:key/abcd1234-5678-90ab-cdef-000011112222"
  },
  "display_name": "prod-us-key"
}
```